A 400 error from Amazon Bedrock when setting up a Claude Managed Agents agent can come from how the model was written. Neither `claude-sonnet-5-5` (a bare Claude model name) nor `anthropic.claude-sonnet-5-5` (no geography prefix) is accepted, and the ARN of an inference profile is turned away as well. What works is the inference profile ID with its prefix, `us.anthropic.claude-sonnet-5-5` for example. These rules govern `model` in `anthropic_beta_bedrock_agent`, a resource of the Anthropic Terraform provider.